On a community forum, locked-out members get the same cheerful automated reply as people asking about badges. The administrator, Hyun-woo, wants lockout messages handled more seriously, with identity checks and an honest sense of how long recovery takes.

The routing example in the Claude Cookbook recipe "Basic workflows" (December 19, 2024), written in Python, sends such tickets to a dedicated "account" prompt. Routing means that one LLM call chooses a specialized prompt based on the ticket's content and a second call answers with it. The account prompt opens "You are an account security specialist." After requiring the reply to start with "Account Support Response:", it tells the model to prioritize account security and verification, provide clear steps for account recovery or changes, include security tips and warnings, and set clear expectations for resolution time. It closes with "Maintain a serious, security-focused tone."

The recipe demonstrates the concept and is not production code.